Passing `--add-dir` twice in Claude Code can add two outside directories that share a folder name. On v2.1.309 or later, if their skills clash, the command prefix starts with the parent folder's name. Consider these flags:

```
--add-dir ../a/cli --add-dir ../b/cli
```

When each directory has a `verify` skill in `.claude/skills/` and no `verify` skill exists elsewhere, the one in `../a/cli` is `/verify`. The one in `../b/cli`, which clashes with a directory added earlier, is `/b/cli:verify`.